How long does the record of an agent session last? In Claude Managed Agents (beta), a transcript remains until the developer removes it, because each session is a stateful resource. The data retention status of the session event stream is listed as not eligible for ZDR, short for Zero Data Retention. Self-hosted Managed Agents under Legacy ZDR is the one arrangement outside that rule.